"Claude Platform" has a narrow meaning in the vocabulary of Enterprise Frontier Safeguards (EFS), Anthropic's beta Zero Data Retention offering for eligible organizations. It means the Claude API, set up in the Claude Console. EFS guidance lists Claude Platform on AWS and Claude Models on Google Cloud (Anthropic managed) as separate entries with their own rules. For example, a customer-owned bucket on Claude Platform can be in Amazon S3 or Google Cloud Storage, while Claude Platform on AWS uses Amazon S3.